`cache_control` marks a prompt cache breakpoint on the Claude API, and thinking blocks, which hold Claude's reasoning, don't accept it. They are still cacheable. A thinking block is stored as part of the content that comes before a later breakpoint. In a tool loop, the history, thinking blocks included, is cached when the application sends the request that carries the tool results.